# Design note: how much content the Claude Code simulator event carries

`claude_code.host.mobile_simulator.action` is the OpenTelemetry event for actions handled by Claude Desktop's built-in iOS Simulator tools, available in Claude Code v2.1.213 or later. It describes a call while leaving out or redacting some of that call's content.

## Independent of the tool details setting

Attributes from Claude Desktop have keys prefixed `sdk_host.` and string values. You get them with `OTEL_LOG_TOOL_DETAILS` set or unset. Anyone who needs the actual arguments looks at the separate tool result event after turning on this variable:

```bash
export OTEL_LOG_TOOL_DETAILS=1
```

With that value, the tool result event includes arguments such as typed text and unredacted URLs.

## URLs

An `open_url` call adds `sdk_host.url` and `sdk_host.url_scheme`. Claude Desktop treats the parts of the address differently:

| Part of the URL | Treatment |
| - | - |
| User name and password | Removed |
| Query values and fragment | Replaced with `redacted` |
| Host and path | Kept |
| Query parameter names | Can be kept |

When the URL is a `file:` URL or has no host, the scheme is all that Claude Desktop sends.

## Options and element matching

`sdk_host.action_state` has two meanings, depending on the action. For `press_key`, `set_appearance`, `set_keyboard` and `rotate`, it is the option that the call named, so a key press can show `"return"` and a rotation `"left"`. For a `tap` that selects an on-screen element by its text, it reports which property was compared with that text: `"label"` (the default), `"value"` or `"role"`. The matching text is left out of this event.